**Decision guide: does this design system task in Claude need an organization owner?**

Design systems give Claude a company's colors, type and components. They are in beta on Pro, Max, Ultra, Team and Enterprise plans and aren't available on Free.

| Task | Organization owner needed? |
|---|---|
| Turn the feature on (Team, Enterprise) | Yes. An owner enables the template under Organization settings > Artifacts. On Enterprise, an owner may also limit it to some groups. |
| Migrate from standalone Claude Design (claude.ai/design), which is closing | No. One person starts it from the Artifacts page for the whole organization, and the originals don't change. |
| Open, share, rename or delete your own design system | No. Use the row menu in Settings > Design systems. |
| Share with the whole organization | Yes. Invite the owner from Share with Owner access. They choose Anyone at [your organization] and confirm. |
| Set the default | Yes, and only after it is shared with everyone. |

For people who aren't owners, Anyone at [your organization] and Default design system appear grayed out in Share.

An owner can set the default with the Default design system switch in Share or with Set as default in Settings > Design systems. Team and Enterprise owners can also set or remove it under Organization settings > Artifacts, which shows them every design system shared with the organization. Only one default exists at a time, and a new choice replaces the old. The message "This design system can't be the default yet" means the organization-wide share is still missing.

To check the current state, read the Usable by column and the Default badge in Settings > Design systems.